**Q: Is skill visibility in Claude Code only on or off? I'd like a skill I can run by hand that Claude doesn't know about.**

There are four levels, set per skill name under `skillOverrides` in a settings file:

* `"on"`: Claude sees the skill and you can type `/name`.
* `"name-only"`: Claude sees the skill's name without its description.
* `"user-invocable-only"`: Claude doesn't see the skill, but typing `/name` still works.
* `"off"`: Claude doesn't see the skill, and `/name` is hidden from autocomplete.

The third fits your case:

```json
{
  "skillOverrides": {
    "deploy": "user-invocable-only"
  }
}
```

These values don't apply to skills from plugins installed from a marketplace, which you manage through `/plugin`.